**How big is the Zoom Conference Room Connector API? I'm trying to get a feel for how much there is to wrap.**

The Zoom plugin's reference in Anthropic's knowledge-work-plugins repository lists 20 endpoint operations for the Zoom Conference Room Connector API. They are spread over 9 path templates and grouped under 5 tags, the labels that sort operations by subject. Api Connector is the largest tag, with 7 operations. Cisco/Polycom Rooms and Room Template have 5 each, Account has 2, and Participant has 1. The operations outnumber the path templates because most paths accept several HTTP methods: `/crc/managed_rooms/{deviceId}`, for example, takes GET, PATCH and DELETE.